Bench researchers, computational scientists and clinical scientists working in the life sciences can learn to work with Claude even if they have never used an AI tool. The format suits short sittings: no lesson is shorter than 2 minutes or longer than 7, and most have the learner doing an exercise directly in Claude. Claude Academy offers this for that audience as the beta course AI Fluency for Scientists.